**Where does the compaction beta go on `bedrock-runtime`?**

*I'm porting code from the Claude API, where I pass `compact-2026-09-04` as a header. Same approach on Amazon Bedrock's runtime?*

The placement changes. On Amazon Bedrock's `bedrock-runtime`, on-demand compaction is available in beta through the InvokeModel API, and you send the `compact-2026-09-04` beta in the request body.

On-demand compaction is the feature in which your application sends a conversation with `"compaction": {"type": "summarize"}` and Claude returns one signed `compaction` block holding a summary, with no reply. The beta is required on that request and on each later request that carries the block, so move it into the body for your follow-up InvokeModel calls as well as for the summarization call.